`/fast`, the Claude Code command for fast mode, changed its model coverage in version 2.1.219 (July 24, 2026). Opus 4.7 was removed from fast mode, which left `/fast` applying to Opus 5 and Opus 4.8. The same release updated the claude-api skill so that it defaulted to Claude Opus 5 and included a migration path from Opus 4.8.